`claude plugin list --json` makes Claude Code print an array containing one object per plugin installation. Four fields are present in every object: `id`, `version`, `scope`, and `enabled`. The `enabled` field is a boolean saying whether the plugin is enabled in your merged settings. Every other field, such as `installPath` or `errors`, appears only when it applies to that installation.

```bash
claude plugin list --json
```